The per-session `secret` (named `Secret` in the C# and Go SDKs) can arrive on a work item that a self-hosted Claude Managed Agents worker (beta) claims. The worker uses it instead of the environment service key, and memory store access depends on it because those endpoints refuse the service key. Hand the `secret` only to the sandbox serving that session. It must stay out of images and shared volumes, and it must never appear in logs.